**We set `inference.headers` and export traces from our self-hosted Claude Managed Agents deployment. That's just plumbing, so I was going to copy the config over to 0.20.0 untouched. Any risk?**

Yes, review it first. A deployment should check its headers and telemetry for the 0.20.0 upgrade if it uses any of these three: `inference.headers`, exported traces, or `OTEL_LOGS_EXPORTER`. You have two of them.

Skipping the check can go wrong in three ways. The server might fail to start, it might export its log, or its MCP calls and model calls might be rejected. Do the review before the maintenance window, and make any edits only in the new release's files.